**What to copy when replaying Claude's turn in an agent loop**

Before each new request, the research agent in the Claude Cookbook's context engineering notebook converts Python SDK response blocks into plain dictionaries for the assistant message. Written output is copied as is. A tool call retains its ID, name and input. Reasoning is stored together with its signature, and a summary produced by compaction is stored under `content`. The matching Claude API block types are `text`, `tool_use`, `thinking` and `compaction`.

```python
{"type": "text", "text": block.text}
{"type": "tool_use", "id": block.id, "name": block.name, "input": block.input}
{"type": "thinking", "thinking": block.thinking, "signature": block.signature}
{"type": "compaction", "content": block.content}
```